Plays in Common Room often have near-duplicate names, so after searching objectType `Segment` with a `like` `stringFilter` on `segmentName`, Claude is instructed to ask the user or state which play it picked. Reps and teams are resolved differently. A rep's `repId` is read from a `groupBy: ["rep"]` query on the team, and a team name is matched against the list of Personas, accepting abbreviations such as "BDR" for "Business Development Representative". All three lookups are laid out in the Common Room plugin's manager-report skill.